**Telling generated answers from snippets, citations and links**

A generated answer, an ordinary snippet, a cited source, a linked reference and a conversational follow-up are five different things to encounter in AI search. Sorting AI search and answer surfaces while keeping those five apart is a classification task that one Automations.app skill handles. The Claude marketplace lists it inside the AI Search & SERP plugin (SERP stands for search engine results page) as `ai-search-surface-inventory`.